**The no-marketplace route for Claude Code plugins**

The no-marketplace route is a way to distribute a Claude Code plugin without listing it in a marketplace, the JSON catalog from which plugins are installed by name. The author needs only the plugin's folder and sends that folder, or a `.zip` of it, to the people who should have it. Those recipients are the only ones who can install it. They receive no automatic updates, since what they load is the copy the author sent.